**The HIPAA confirmation check in Claude Desktop**

The HIPAA confirmation check for Cowork (local mode), meaning Cowork sessions that run locally in Claude Desktop, is run by an IT or security administrator on one managed computer. It happens after the Primary Owner applies the HIPAA configuration, either the unified one on Claude Enterprise plans or the earlier (local mode) one. It has four steps: have an Owner check that Cowork is on, restart Claude Desktop, look for the **HIPAA configured** label in the account menu, and, if the organization uses Cowork monitoring, inspect the monitoring events.